Lucía is building a form for her support team: paste a webhook's identifier, press a button, see its details. She has to decide what inputs the form needs and how much text the box should accept.

The form calls the Claude API's Get Organization Webhook Endpoint operation, which returns a webhook endpoint owned by the organization rather than a workspace. The operation has one path parameter, `webhook_endpoint_id`. It is a string holding the ID of the webhook endpoint, with a maximum length of 2048. Lucía therefore needs one text field capped at 2048, whose value goes at the end of the path:

```
GET /v1/organizations/webhooks/{webhook_endpoint_id}
```

Her backend adds `anthropic-beta: webhooks-2026-10-07`, since this beta API returns `404` without it. It also returns `404` until Anthropic enables the organization, and it is unavailable to organizations with HIPAA readiness enabled.